**What connector ships with Store Manager for Horoshop, and what address does it talk to?**

The connector is named Makebox Horoshop, and it connects to ua.makebox.ai. It appears under "What's included" in the Claude marketplace listing for Store Manager for Horoshop by MakeBox, the plugin for managing a Horoshop (Хорошоп) online store from chat. If you get a connector error, the same plugin has a skill called `connect-horoshop`, which is described as explaining what such an error means and how to add or replace the store connection.